A pest control advice app wraps its Claude call in a try/except block and treats anything that doesn't raise as a finished treatment plan. One day a user asks something harmful, no exception fires, and the parser receives a message declining to help.

The app relies on structured outputs on the Claude API, with `claude-sonnet-5-6` producing JSON to a schema. A safety refusal isn't an HTTP error. It returns status 200 with `stop_reason: "refusal"`, and the generated tokens are billed. The output might not fit the schema, since the refusal message takes precedence over schema constraints. A Python check on the `response` from `client.messages.create` separates the cases:

```python
if response.stop_reason == "refusal":
    print("Claude declined this request")
elif response.stop_reason == "end_turn":
    texts = [block.text for block in response.content if block.type == "text"]
    plan = json.loads(texts[-1])
```

Cost tracking should include refused requests.